Order matters in the request that follows a summary on the Claude API: the summary comes first, the messages it covers are left out, and any recent turns you chose to keep come after it unchanged. Thinking in the kept turns can remain valid on models with preserved thinking. This pattern arrived in beta on September 14, 2026 (header `compact-2026-09-04`), and the summary is the signed `compaction` block returned by on-demand compaction in the Messages API.